A tool's JSON schema in the Claude API is the description that accompanies a tool function. You write the function first, and then you create the schema, which tells Claude what arguments the function expects and how to use it. Claude treats the schema as documentation: it reads it to understand when the tool should be called and how to call it. For a Python function named `get_current_datetime`, for instance, the schema would tell Claude that there is a `date_format` argument and that it takes a string.